A workspace ID, when an MCP server's authorization server asks for one during workload authorization grant (WAG) setup, should be the ID of the workspace where the sessions run. It covers every current and future agent there. Agent IDs work differently: include each agent that calls the server in a multiagent session, keeping in mind that an inline agent uses the identity of the session's agent. Once registration is done, reference the vault at session creation as with any other vault. WAG is a request-only Claude Managed Agents beta on the Claude API.